**Q: Some users will be mid-chat when we change models to Claude Sonnet 5.6, and we're consolidating API accounts the same week. What could bite us?**

Two steps on the Messages API migration checklist apply. When a conversation changes models, send its full history. That holds for every starting model.

The account step depends on where you start. From Claude Sonnet 5, Claude Sonnet 4.6, Claude Sonnet 4.5, Claude Sonnet 4, or Claude Haiku 4.5, replay stored conversations through the account that produced them. If you run one of those five, track which account each stored chat came from before you consolidate, and route its replay there. The checklists for Claude Sonnet 5.5 and Claude Haiku 5.5 are the only two that don't include this account step.